**`next_page` as the only stop signal**

`next_page` is the cursor that list endpoints of the Claude Enterprise Plugins API return with each page. Send its value back unchanged as `page`, and finish only when it is `null`:

```
GET /v1/organizations/plugins
GET /v1/organizations/plugins?page=<next_page from the previous response>
```

The cursor is opaque, so never parse, edit, or construct it. List plugins might return fewer rows than `limit`, or none at all, while `next_page` is still set, which makes the row count unreliable for detecting the end.